**Q: First day with the Python SDK and Claude Managed Agents. I have a `session_id`. How do I ask a question and watch what the agent's workflow does?**

Open the session's event stream first, send your message inside that block, and then loop over the events. The calls live under `client.beta.sessions.events`, since Managed Agents is in beta:

```python
with client.beta.sessions.events.stream(session_id) as stream:
    client.beta.sessions.events.send(
        session_id,
        events=[
            {
                "type": "user.message",
                "content": [{"type": "text", "text": "Review the files in /contracts."}],
            },
        ],
    )
    for event in stream:
        match event.type:
            case "workflow_run.created":
                print(f"Run started: {event.name}")
            case "session.status_terminated":
                break
```

Each `case` matches on `event.type`. A workflow run is one execution of a program that the agent wrote. This skeleton exits only on termination, so add branches for `workflow_run.status_ended`, `session.status_idle`, and tool calls.